**Adding one more element to a list that lives in the body**

There is no way to extend a stdin array from the command line with Anthropic's `ant` CLI. If a YAML or JSON body lists three tools and the command adds a flag for a fourth, the Claude API request carries only the fourth. To send all four, either write the new entry into the body or drop the body's list and pass every element as a flag. The flags involved are the repeatable ones, `--tool`, `--event` and `--message`, each use of which appends a single element to the flag-built array.